# Troubleshooting: an Admin API request for service accounts is rejected after an OAuth token was exported

**Symptom.** A script that uses an Anthropic SDK's default client, or an `ant beta:organization` CLI command, can list organization members but is refused when it works with service accounts. The operator has already exported an `org:admin` OAuth token in `ANTHROPIC_AUTH_TOKEN`.

**Background.** Some endpoints of the Anthropic Admin API are OAuth-only. Service accounts, federation issuers and federation rules turn API keys away, and so do requests that create, change or delete a telemetry destination. An `org:admin` token is accepted on all of these, and on nearly all other Admin API endpoints of a Console organization.

**Likely cause.** `ANTHROPIC_API_KEY` is still set in the shell. With both variables present, the SDK and the CLI choose the API key and the token goes unused.

**Fix.** Remove the key from that shell so the token is the credential that gets read:

```bash
unset ANTHROPIC_API_KEY
export ANTHROPIC_AUTH_TOKEN=$(ant auth print-credentials --profile admin --access-token)
```

Here `admin` is an `ant` profile that logged in with `--scope "org:admin"`. These tokens are short-lived, so repeat the export after a 401.

**A misleading clue.** Seeing `authorization: Bearer` on the outgoing request does not prove that the OAuth token was used. The API takes an API key in `x-api-key` or in `authorization: Bearer`, and SDK and CLI releases that send API version `2026-10-21` put the key in the Bearer header. Check the environment variables instead.

**After the fix.** If the script also reads the Compliance API's Activity Feed, that call needs an Admin API key, because the `org:admin` token does not extend to the feed.